Fatima is writing a small shell wrapper for a consultancy whose clients sit on different clouds. It fetches a workspace's throughput caps, and she has set up separate version settings for AWS and Google Cloud, assuming each would want its own.

For List Workspace Rate Limits, Anthropic's example requests for Claude Platform on AWS and for Google Cloud (Anthropic managed) send an identical version header:

```bash
-H 'anthropic-version: 2026-10-21'
```

One shared value therefore covers both branches of her wrapper. The differences lie elsewhere. The AWS request goes to `aws-external-anthropic.$AWS_REGION.api.aws`, is signed with SigV4, and adds the `x-amz-security-token` and `anthropic-workspace-id` headers. The Google Cloud request goes to `claude.googleapis.com` and authenticates with a bearer token from `gcloud auth application-default print-access-token`. `anthropic-version` is listed as an optional header for this endpoint, and Fatima sends `2026-10-21` on both platforms.